Fourteen tools, which fall into three naming patterns, appear on one Claude marketplace listing for querying deals, engagement and pipeline. Seven names end in `_by_id`: `account_by_id`, `conversation_by_id`, `conversation_recording_by_id`, `conversation_transcript_by_id`, `opportunity_by_id`, `person_by_id` and `user_by_id`. Five begin with `search_`: `search_accounts`, `search_conversations`, `search_opportunities`, `search_people` and `search_users`. The remaining two are `current_team` and `current_user`. Together these make up the tool list of the Salesloft integration for Claude.